A sales lead named Tomás linked his work mailbox to Claude weeks ago. Today he asks for last quarter's emails from a distributor, and Claude returns an error instead of results. He forwards a screenshot to the help desk.

When a member is already connected to Claude's Microsoft 365 connector and a Microsoft Entra Conditional Access policy blocks them, the error surfaces at the moment Claude uses a Microsoft 365 tool. The message contains:

- an AADSTS code
- a note that the request was blocked by a Conditional Access policy
- a Trace ID and a Correlation ID

The help desk technician should keep all three pieces. The Trace ID and Correlation ID can be searched for in Entra, and the AADSTS code shows what kind of policy was involved. This applies to work and school accounts in an Entra tenant.